**Also let code use your GPU (Claude Science)**

**Also let code use your GPU** is the Claude desktop app option that gives Claude Science code access to an Apple silicon Mac's GPU, and with it on, code can escape the sandbox and do anything you can on the Mac. Select it while turning on **Run directly on this Mac**; toggle that setting off and on if it's already on. Without the option, connect with remote control, answer yes to the GPU and restart questions (restarting stops running code), and ask Claude in the new chat to check GPU access. Over SSH, ask Claude how.